A script that opens a Claude Code tab in VS Code can resume an earlier session instead of beginning from nothing. The session has to belong to the folder that VS Code has open, and the tab falls back to a fresh conversation when the given ID isn't found. Pass the session's ID, shown here as a placeholder, in the optional `session` query parameter of the open URL:

```text
vscode://anthropic.claude-code/open?session=<session-id>
```